Every night a cleanup job at a used-car marketplace clears out the day's agent runs. The developer who wrote it was surprised to learn that the vehicle spec sheets uploaded for those runs had never been part of the cleanup.

The listing-writer agent runs on Claude Managed Agents, currently in beta, where removing a session and removing an uploaded file are separate API operations. A session is the running agent instance that performs a task; the files are what the marketplace uploaded. Uploaded files need a deletion of their own.

The job therefore needs two steps: delete the finished sessions, then delete the spec sheets that are no longer wanted. Neither step has to wait for a particular moment, since both sessions and files can be deleted through the API at any time.